**Can I see whether a business's visibility is going up or down over time with Local Falcon in Claude? My understanding is that it can look at rivals too.**

You have both points right. The Local Falcon MCP server, offered as a plugin in the Claude marketplace, tracks visibility trends over time, and two of its listed tools are for trend reports: `listLocalFalconTrendReports` and `getLocalFalconTrendReport`. On rivals, the marketplace listing says that the server's capabilities include researching competitors to identify strategic opportunities, and it names competitor intelligence as one of the areas that the plugin's 37 tools serve. Visibility here means how a business appears across AI search results and traditional map platforms.